# Pull request description: Azure resources for the Claude API inference worker on AKS

**What this adds.** The Azure side of Entra Workload Identity, so that pods on Azure Kubernetes Service (AKS) can obtain Microsoft Entra tokens and exchange them for Claude API access through Workload Identity Federation.

**Cluster.** The update switches on the OpenID Connect (OIDC) issuer and workload identity. The issuer URL is saved because the federated credential needs it.

```bash
az aks update --resource-group <RESOURCE_GROUP> --name <CLUSTER_NAME> \
  --enable-oidc-issuer --enable-workload-identity

AKS_OIDC_ISSUER=$(az aks show --resource-group <RESOURCE_GROUP> --name <CLUSTER_NAME> \
  --query oidcIssuerProfile.issuerUrl -o tsv)
```

No webhook deployment is included. Enabling workload identity on AKS installs the `azure-workload-identity` mutating webhook, and a manual install applies only to non-AKS clusters.

**Identity and trust.**

```bash
az identity create --resource-group <RESOURCE_GROUP> \
  --name claude-inference-identity --location <LOCATION>

az identity federated-credential create --resource-group <RESOURCE_GROUP> \
  --identity-name claude-inference-identity --name claude-inference-aks \
  --issuer "$AKS_OIDC_ISSUER" \
  --subject system:serviceaccount:inference:claude-inference \
  --audience api://AzureADTokenExchange
```

The federated credential makes the user-assigned managed identity trust the cluster's issuer for one service account. The subject names it: `claude-inference` in the `inference` namespace.

**Notes for reviewers.**

- Please leave `api://AzureADTokenExchange` as it is. Entra requires this fixed audience on incoming Kubernetes service account tokens. It is unrelated to the app registration that represents the Claude API audience. That registration's client ID shows up later, as the `aud` of the v2.0 Entra token that the Anthropic federation rule checks.
- Follow-up changes need two values from the identity. Its `clientId` belongs in the Kubernetes service account annotation and reaches the pod as `AZURE_CLIENT_ID`. Its `principalId`, the Object ID, is the `oid` claim for the Anthropic federation rule to match.